**`server_timeout` belongs with the truncation cases**

`server_timeout` is a beta `stop_reason` in the Claude Messages API, and response-handling code should count it as truncated output. It means that the API ended a request with Resumable Messages (beta) enabled at or before its server timeout. The `content` array keeps only the blocks that were complete. Whether the rest of the turn is recoverable shows in `stop_details.resumption`: when the `type` of that object is `available`, the object carries a token, and the application resumes the turn with it.